**Headers on a Get Messages Usage Report request**

A curl request to Get Messages Usage Report (`GET /v1/organizations/usage_report/messages`) on `api.anthropic.com` carries two headers:

```bash
-H 'anthropic-version: 2026-10-21' \
-H "Authorization: Bearer $ANTHROPIC_API_KEY"
```

The `Authorization` header authenticates the caller by sending the Anthropic API key as a bearer token. The `anthropic-version` header sets the API version, here `2026-10-21`. This Claude API endpoint is part of the legacy Usage and Cost API; new integrations belong on `GET /v1/organizations/analytics/usage`.